An accounting firm's automation lead maintains four Claude Code plugins in one marketplace, a catalog of plugins that colleagues add and install from. He has been pasting the same style guide into each plugin folder and often forgets to update one copy.

Symbolic links placed inside the plugin directory remove the duplication. Claude Code copies an installed plugin into its cache and treats each symlink according to where its target resolves. A target inside the plugin's own directory stays a relative symlink and still resolves at runtime. A target elsewhere in the same marketplace is dereferenced, meaning its content is copied in the link's place. A target outside the marketplace is skipped for security, so the guide must live inside the marketplace.

Plugins installed from a local path, or from a `command` source in the default `copy` mode, keep only links within their own directory.